Olivia, an operations coordinator, asked Claude Code to publish a status page that she keeps on the office file server. Claude Code refused the file, although pages stored on her laptop published without trouble.

The location was the cause. Claude Code 2.1.284 (September 28, 2026) changed artifact publishing, which publishes a page as an artifact, to refuse any file on a network share. That means a `\\host\share` path or a `/net` automount. The release made one exception: a file on a mapped network drive that was added with `--add-dir` is accepted.

Olivia therefore has two routes. She can map the share as a network drive and add that drive to Claude Code with `--add-dir`, or she can copy the page to a local folder and publish it from there.